Five Claude models take a thinking token budget when called through the Messages API on the Claude API, and they split three to two by status. Claude Haiku 4.5, Claude Opus 4.5 and Claude Mythos Preview are marked available. Claude Sonnet 4.6 and Claude Opus 4.6 are marked deprecated. The feature behind the budget is extended thinking, written as `thinking.type: "enabled"` with `budget_tokens`. It is a legacy feature overall, and sending it to a Claude 4.7 or later model produces a 400 error.